**Telling Claude nothing is running just before starting a job**

In a bike-share operations tool, one reply from Claude both asks to pause and launches a fleet-rebalancing calculation. The program handles calls in order, reaches the pause first, and reports that no job is active. A moment later it starts one.

The pause is a call to the `wait` tool, part of async tools on the Claude Messages API. Anthropic's Python example avoids the wrong answer with two passes. The first pass over the response's calls skips `wait` and starts everything else. Wait calls are answered afterwards, so the answer accounts for a call started in that same response:

```python
for call in calls:
    match call.name:
        case "run_tests":
            first_results.append(start_tests(call.id, call.input))
        case "wait":
            pass  # Answered after every new call has started

if late_results:
    wait_answer = "A result arrived."
elif running:
    wait_answer = f"No news. The wait ended after {held_seconds} seconds."
else:
    wait_answer = "No call is running."
```

`start_tests` adds the new call to the `running` dict.